**How a drawing line becomes a prior-model line**

Intake cannot see everything, so a quote line's geometry path can change once modeling begins, with the reason recorded. A line classed C2, built from a drawing, becomes path B when the estimator names a different part's model on file as the starting point. Pointing to an earlier revision of the same part never moves it to B. The initial class comes from the intake form's `geometry_path` field or, when that is missing, from `source_documents`, and Claude says that it classified that way. Claude for Manufacturing's rfq-to-quote skill calls this rule path classification (R1).